A sheet-music library's build script already emits JSON request bodies for its Claude API resources. The developer assumes that moving them into version-controlled files means translating everything, and starts drafting a `skill.json` as well.

With the `ant apply` CLI command (version 1.30.0 or later), a resource file holds the request body that would go to that kind's create endpoint, written as YAML, JSON or Markdown. The JSON format can stay. A memory store file in `memory_stores/`, for example, can read:

```json
{
  "name": "Catalogue notes",
  "description": "Naming decisions recorded between runs."
}
```

The `skill.json` draft should be dropped, because skills are the exception to the choice of format. A skill is a directory with a `SKILL.md` at its root, conventionally under `skills/`, and `ant apply` uploads that directory as one bundle.